# Exercise: one Python function for customers inside and outside EFS on Amazon Bedrock

**Task.** A platform serves Claude to end customers through Amazon Bedrock. Some have Enterprise Frontier Safeguards (EFS), with a dedicated Bedrock project linked to their user profile. Write a function with the Anthropic Python SDK that names the project for EFS customers and omits it for a customer who has left EFS. Install the latest SDK version and its Bedrock package first.

**Solution.**

```python
from anthropic import AnthropicBedrock

client = AnthropicBedrock(aws_region="us-east-1")

def ask(text, profile_id, project_id=None):
    options = {}
    if project_id is not None:
        options["extra_headers"] = {"X-Amzn-Bedrock-ProjectIdentifier": project_id}
    return client.messages.create(
        model="us.anthropic.claude-fable-5-2",
        max_tokens=128,
        messages=[{"role": "user", "content": text}],
        user_profile_id=profile_id,
        **options,
    )

print(ask("Hello", "uprof_011CZkZCu8hGbp5mYRQgUmz9", "proj_abc123def456").content)
```

**Why a header?** The SDK's `bedrock-runtime` client calls `InvokeModel`, which takes the project ID in `X-Amzn-Bedrock-ProjectIdentifier`. Setting the SDK's workspace ID argument would not name the project.

**A risk in this design.** If a lookup bug passes `None` for an active EFS customer, the request names no project and can be served without EFS, with no error raised.

**Using it during offboarding.** When a customer leaves EFS or loses approval, stop passing `project_id` first. Next, run `aws bedrock put-trusted-access-program-project-enrollment` with `--program-identifier anthropic-efs`, the project's ID, its Region and `--opt-in disabled`. From then on, calls that still name the project can fail with a 400 error, and Amazon stores and reviews that customer's retained requests.